The prompt cache TTL (time-to-live) on the Claude API sets how long a cached prefix survives without being read. Pick it by the start-to-start gap between requests that share the prefix:

| Gap between request starts | TTL choice |
|---|---|
| Under 5 minutes | 5-minute TTL (the default) |
| 5-60 minutes | 1-hour TTL |
| Over an hour | Neither helps directly |

The 1-hour option is written as follows:

```json
"cache_control": {"type": "ephemeral", "ttl": "1h"}
```